Amazon Bedrock (bedrock-runtime) provides vision, Claude's image input feature, through the Messages API, and all Claude models are covered. Three conditions come with it. Image sources must be base64, each image is limited to 5 MB as measured base64-encoded, and the total request size is lower. These match the Messages API conditions on Amazon Bedrock.